**What exactly does tunnel setup generate, and when does it expire?**

*Filling in our certificate inventory. We let the MCP tunnels setup component do everything and never touched a PKI tool.*

You have two entries to record. The setup component, the `setup` binary inside the `mcp-proxy` image, generates:

- a CA certificate: ECDSA P-256, valid for 5 years
- a server certificate: RSA 4096-bit, with a wildcard Subject Alternative Name (SAN), valid for 90 days

Both comply with the tunnel certificate requirements automatically. The detailed rules on extensions, key sizes and signatures need your attention only if you issue certificates through your own PKI, which you don't. MCP tunnels on Claude Platform are in research preview.